**`model_validate` on `structured_output` in the Python Claude Agent SDK**

`FeaturePlan.model_validate(message.structured_output)` converts an agent's structured output, the validated JSON from the end of a run, into an instance of the Pydantic model `FeaturePlan`. Three conditions come before the call: the message is a `ResultMessage`, `message.is_error` is false, and `message.structured_output` is present. Afterward, attributes such as `plan.summary` are available with full typing.

```python
import asyncio
from pydantic import BaseModel
from claude_agent_sdk import query, ClaudeAgentOptions, ResultMessage


class FeaturePlan(BaseModel):
    feature_name: str
    summary: str


async def main():
    try:
        async for message in query(
            prompt="Plan how to add dark mode support to a React app.",
            options=ClaudeAgentOptions(
                output_format={
                    "type": "json_schema",
                    "schema": FeaturePlan.model_json_schema(),
                }
            ),
        ):
            if (
                isinstance(message, ResultMessage)
                and not message.is_error
                and message.structured_output
            ):
                plan = FeaturePlan.model_validate(message.structured_output)
                print(f"Summary: {plan.summary}")
    except Exception as error:
        print(f"Session ended with an error: {error}")


asyncio.run(main())
```